**How do I remove the saved token from the Claude Code Discord plugin?**

Pass `clear` to the plugin's configure skill:

```
/discord:configure clear
```

The skill has Claude delete the `DISCORD_BOT_TOKEN=` line from `~/.claude/channels/discord/.env`, the file where the plugin stores the Discord bot token. If that line is the only one in the file, the whole file is deleted instead. Keep in mind that the plugin's server reads `.env` once at boot, so token changes need a session restart or `/reload-plugins` before they apply.